Self-hosted sandboxes in Claude Managed Agents (`config.type: "self_hosted"`) move tool execution onto your infrastructure, and several security duties move with it. As the operator you own hardening of the container and restriction of the sandbox's network egress. You hold and rotate `ANTHROPIC_ENVIRONMENT_KEY`, the credential for the environment's work queue. You also run the tool process with least privilege and decide how logs are retained and redacted.